**Downloadable files in unified Claude**

Unified Claude, the experience in which chat and Claude Cowork share one conversation, can produce files for you to download. These include documents, spreadsheets with working formulas, and presentations that open in PowerPoint. Each file appears alongside the conversation, and from there you can either download it or ask Claude to change it. The experience is offered on Pro, Max, and Ultra plans on web, desktop, and mobile, and on Team and Enterprise plans where **Chat and Cowork unified** is turned on.